**As an admin, I assume each user picks auto-posting in Claude Tag and there's no plan for me to override that. True?**

No, an admin control is planned for Enterprise. Anthropic said on September 24, 2026 that admins on Enterprise plans will be able to require review for everyone. This concerns personal connectors in Claude Tag, where Claude uses a member's own connected tools for that member's request in a Slack channel. Members can otherwise choose between reviewing each response before it posts and using auto mode, which posts automatically unless Claude determines that sensitive content needs review. The control was described in the future tense: on that date personal connectors were rolling out on Team plans, with Enterprise to follow.